A youth soccer league exports match results as a .csv file. The developer wants two things from Claude: a friendly written recap, and a real analysis of scoring trends with a chart.

On Claude Platform, the goal decides how the .csv travels. For the recap, Claude reads the file as text. Either include its contents directly in the message, or upload it through the Files API with an explicit `text/plain` content type.

For the trend analysis, the file should be treated as a dataset. Upload it for the code execution tool and reference it in the Messages request with a `container_upload` block, which sends a file to that tool:

```json
{
  "type": "container_upload",
  "file_id": "file_011CNha8iCJcU1wXNR6q4V8w"
}
```

The `file_id` is the `id` from the upload response.